An Enterprise Frontier Safeguards (EFS) Transcript on Claude Platform leaves out four things belonging to the platform that serves the customer: the system prompt, tool definitions, MCP server definitions, and output schemas. Transcripts are readable copies of prompts and responses. The omission is incomplete protection, because a customer who holds the bucket and sends requests might still infer text the platform adds, including the system prompt and tool definitions.